A developer building a bug-fixing bot for a logistics company's monorepo wants a slide that ranks Claude models against entries on the public SWE-bench Pro leaderboard. She plans to paste in the scores from Anthropic's cost-optimization measurements for Claude Platform.

That comparison doesn't hold. SWE-bench Pro is Scale AI's benchmark of long-horizon software engineering tasks, and Anthropic's cost and score measurements use a 482-problem subset selected for compatibility with Anthropic's evaluation harness. The scores are not comparable to the public leaderboard. They are also not comparable to the SWE-bench Pro results in the Claude Opus 5.5 system card, which come from runs at `max` effort on a different problem set.

She should leave the leaderboard and system card numbers off that slide. The subset comparisons serve as a guide to models and effort levels, to be confirmed on her own repository's tasks.